**My shell profile still exports `CLAUDE_CODE_AUTO_BACKGROUND_WORKER_CHECKIN_SECONDS`. That's still the right variable for Claude Code, isn't it?**

It's out of date for current releases. Claude Code removed `CLAUDE_CODE_AUTO_BACKGROUND_WORKER_CHECKIN_SECONDS` in v2.1.283, and the environment variable to use in its place is `CLAUDE_CODE_WORKER_CHECKIN_SCHEDULE`. If you run v2.1.283 or later, delete the old export from your profile file, such as `~/.bashrc` or `~/.zshrc`, and move to the replacement. Look under the `env` key of your `settings.json` files as well, since Claude Code variables can be set there too. Removing a variable from a settings file takes effect the next time you launch `claude`.